A weekly summary script at an engineering consultancy prints who asked for which role in Claude and crashes on some rows. Dmitri, who wrote it, had assumed that every answered request names both a person and a role.

His data comes from the `admin_request_resolved` activity in the Compliance API feed (`GET /v1/compliance/activities`), which records that a member's request for admin action was approved or dismissed. Both fields he relies on are optional strings that can be null. `requested_role` is the role the member asked for, when the request was for a role. `requester_user_id` identifies the member who filed the request, and it is unset for request types filed by no member account.

Dmitri changes the script to print a blank when either field is missing or null, and reads `request_type`, for example `"role_upgrade"`, to tell which kind of request each row describes.